Hundreds of notes have piled up in the saved knowledge of a film-production assistant, arranged in paths by shoot, scene and department. The location manager's screen should show one shoot only, but today the app downloads everything and filters with string matching.

Claude Managed Agents memory stores (beta) can narrow the listing themselves. ListMemories returns the contents of a store and accepts two filters, `path_prefix` and `depth`:

```
GET /v1/memory_stores/{memory_store_id}/memories
anthropic-beta: agent-memory-2026-07-22
```

Setting `path_prefix` to the shoot's path restricts the results to that part of the store, and `depth` is the second filter available on the same call.

The results are not all of one type. An item can be a `Memory`, which is an individual text document, or a `MemoryPrefix`. The screen's rendering code needs a case for each and should not assume that every item is a `Memory`.